The `InvokeModel` API on Amazon Bedrock's `bedrock-runtime` endpoint is one of two paths to Claude that the Anthropic TypeScript SDK supports on Bedrock; the `bedrock-mantle` endpoint is the other. Either path begins with the same dependency:

```bash
npm install @anthropic-ai/bedrock-sdk
```

After installation, the endpoint decides the client. Code that targets `bedrock-runtime` with `InvokeModel` needs `AnthropicBedrock`, whereas code that targets `bedrock-mantle` needs the client whose name echoes it, `AnthropicBedrockMantle`.